"Do I change my side or Anthropic's side?" asks the engineer behind a ski-rental reservation site. His login library expects RS256, the tokens from Claude account logins arrive signed with ES256, and the library's docs list ES256 among the algorithms it can verify.

His own side comes first. For Sign in with Claude, which is in beta, setting the library or service to ES256 is the preferred fix whenever it expects RS256 but can verify ES256. He finds the algorithm setting in the library's docs and changes it.

That setting controls only what the library accepts. It has no effect on how Anthropic signs the ID tokens. The signing changes only through the **ID token signing algorithm** switch on the app's **Settings** tab in the Claude Console, which is meant for libraries or services that can't verify ES256.